**Attributes of `claude_code.hook_plugin_metrics`**

The `claude_code.hook_plugin_metrics` OpenTelemetry event in Claude Code, logged when an official-marketplace plugin hook emits per-invocation metrics, carries these event-specific attributes:

* `plugin_id`: the plugin identifier, written as `<name>@<marketplace>`
* `hook_event`: the hook event type that emitted the metrics
* Up to 20 metric keys supplied by the plugin

Each plugin-emitted key has a Boolean or number value, and its name matches this pattern:

```
^[a-z][a-z0-9_]{0,39}$
```